**`limits.max_event_read_bytes` and `limits.max_model_request_bytes`**

These two settings are the session size limits of a self-hosted Claude Managed Agents server. The first caps how many bytes of one thread's events the server reads into memory, and the second caps how many bytes of messages one model call can hold. Either limit can permanently end a session that has grown very long or very large. An operator who changes either setting from its default should use a value of at least 1 MiB.